A data analyst at a Claude Enterprise company is loading Plugin access records into a spreadsheet. Some records carry a user identifier, some a group identifier, and some neither, which breaks her column mapping.

The shape depends on the target. Each item in the `data` array from List Plugin Shares in the Plugins API is a `BetaPluginShare` with `type` (always `plugin_share`), `granted_at`, `plugin_id` and `target`. The `target` takes one of three forms: type `organization` for every member, type `rbac_group` with an `rbac_group_id`, or type `organization_member` with the member's `user_id`. An organization-wide share has no extra ID:

```json
{
  "granted_at": "2026-03-14T09:26:53.589793Z",
  "plugin_id": "plugin_01JyHfbRkZvD1gW7oTqXc3Ne",
  "target": {
    "type": "organization"
  },
  "type": "plugin_share"
}
```

She should read the target's `type` first, then pick up the matching ID field.